Claude API authentication is chosen by where the code runs. Signing in with the CLI suits code on your own computer, and the command is:

```
ant auth login
```

Workload Identity Federation is the method for CI, or for a server that has an identity provider. The remaining methods cover everywhere else. They include App Attest, which is for an iOS or macOS app, and a Developer API key.